**Plugin upload returns 400 `unsupported_charset`. Fix?**

Look at the `Content-Type` header your client sends. The Create Plugin endpoint of the Plugins API (`POST /v1/organizations/plugins`) returns HTTP 400 with `unsupported_charset` in `error.details.error_code` when that header names a charset other than UTF-8, ISO-8859-1 or US-ASCII. You have two ways out: name one of those three charsets, or name no charset at all. In cURL, a header with no charset looks like this:

```bash
-H 'Content-Type: multipart/form-data'
```

The upload itself stays `multipart/form-data`, with each file part named `files[]`. Only Claude Enterprise organizations can call the Plugins API; it is unavailable to Claude Platform (Claude Console) organizations and to organizations with HIPAA readiness enabled.